A lawyer has just finished a kickoff call with a new client and wants to know what to have ready before setting up the engagement in Claude.

Running `/product-legal:matter-workspace new <slug>`, where the slug is the matter's short name, starts an intake interview. The command belongs to the `matter-workspace` skill in the product-legal plugin of Anthropic's `anthropics/claude-for-legal` repository. The intake collects seven things:

- the client, meaning the party represented, or the internal business unit if in-house
- the counterparty, which may be several
- the matter type
- the confidentiality level
- key facts in 2–5 sentences: what the matter is about, who the stakeholders are, what's at stake
- matter-specific overrides to the practice playbook, such as "client requires 24-month LoL cap not 12"
- the slugs of any related matters

After the interview, the skill writes the matter's `matter.md` file.